An analytics-dashboard reviewer captures pages at a very high resolution. Some requests fail right away, and others begin failing late in a long session once many captures have piled up.

The cause is image size. With the browser use tool on the Claude API (`browser_toolset_20260801`), the API doesn't downscale toolset images. A `screenshot` or `zoom` image over the model's image size limits is rejected. A stricter per-image limit applies once a request holds more than 20 images, which accounts for the late failures.

The fix has two halves, both in the application's executor, the code that runs Claude's browser calls. First, it resizes each image before returning it. Second, it scales Claude's coordinates back up by the inverse of the resize factor before dispatching them. If screenshots are shrunk by a factor of 0.5, a click at (400, 300) is sent to the browser at (800, 600).